A science museum's exhibit team uses a Python tool to gather background for wall panels. It makes one call to Claude with web search and prints the output, which is sometimes only half of the research.

Web search is a server tool that the Claude API runs in its own loop, and a long turn can be paused with `stop_reason` set to `"pause_turn"`. With the Anthropic Python SDK, the fix is a second call that repeats the user message, adds the paused content as the assistant message, and keeps the same `tools`:

```python
client = anthropic.Anthropic()
tools = [{"type": "web_search_20250305", "name": "web_search", "max_uses": 10}]
user_message = {"role": "user", "content": "Research recent deep-sea discoveries"}

response = client.messages.create(
    model="claude-opus-5-6",
    max_tokens=4096,
    messages=[user_message],
    tools=tools,
)

if response.stop_reason == "pause_turn":
    continuation = client.messages.create(
        model="claude-opus-5-6",
        max_tokens=4096,
        messages=[user_message, {"role": "assistant", "content": response.content}],
        tools=tools,
    )
```

The continuation can pause too, so its `stop_reason` also needs a check.